**The Encryption key selector for a workspace on Claude Platform on AWS**

**Encryption key** is the control that links an already registered AWS KMS key to a workspace on Claude Platform on AWS. It sits on the Data retention page of the Claude Console (`platform.claude.com/data-controls/retention`). First select the workspace in the dropdown menu at the top of that page, and then select the key under **Encryption key**.